The opening turn of a conversation has no earlier message ID to report, yet Claude API cache diagnostics are meant to be sent on every turn. Leaving the struct empty fails here: in the Anthropic Go SDK, `anthropic.DiagnosticsParam{}` results in nothing being sent. The fix is to state the null outright with `param.Null[string]()`, imported from `github.com/anthropics/anthropic-sdk-go/v2/packages/param`.

```go
// sends nothing
Diagnostics: anthropic.DiagnosticsParam{},

// correct for the first turn
Diagnostics: anthropic.DiagnosticsParam{PreviousMessageID: param.Null[string]()},
```